A Managed Agents agent that spawns session threads can draw on two kinds of agents: saved ones and ones it defines inline without saving. Saved agents are listed in `predefined_agents` with `type: "agent"`, `id` and a resolved `version`, and defining unsaved ones is allowed only when `inline_agents` has `type: "enabled"`. Both fields belong to an enabled `subagents` member of a `multiagent_20261001` configuration. With `subagents` set to `{"type": "disabled"}`, the agent cannot spawn threads. These shapes come from the Claude API's beta `POST /v1/agents` endpoint, called with the `managed-agents-2026-04-01` beta header.